A sales operations analyst, Fatima, notices that yesterday's product demo still appears as running in the team's internal tracker. The tracker's server was down for an hour, and the notification that the Zoom meeting had finished never got processed.

Her tracker resembles the Node.js example in the Zoom plugin's guide "Automatic Skill Chaining: REST API + Webhooks" (anthropics/knowledge-work-plugins), where status changes only when a webhook event arrives:

```js
if (evt === 'meeting.started') state.status = 'in_progress';
if (evt === 'meeting.ended') state.status = 'ended';
```

If `meeting.ended` is missed, the stored status stays at `in_progress`. The guide's remedy is reconciliation, one of its four failure-handling minimums: run a periodic REST poll to repair missed webhook events. Fatima asks her developer to add a recurring job that queries the Zoom REST API and corrects any stored meeting state that the lost events left out of date.